# Briefing: routing, call records and messaging under Zoom's `phone:master`

**Subject.** `phone:master` is a classic Zoom OAuth scope, documented in the scopes reference of the Zoom plugin for Claude (`partner-built/zoom-plugin` in the anthropics/knowledge-work-plugins repository).

**What it grants.** An app with this permission can view and manage the Zoom Phone information of all sub accounts. A long list of Zoom Phone APIs is associated with it, and the list holds both APIs that read data and APIs that change it. Three groups from that list follow.

**Queues, shared lines and receptionists.** Call queues can be created, listed and deleted. The scope also reaches adding members to a queue, assigning numbers to it and getting its recordings. Shared line groups, abbreviated SLG in one API name ("Update an SLG policy setting"), can be updated or deleted, and their policy settings updated. For auto receptionists, the APIs include "List auto receptionists", "Get an auto receptionist" and "Update an auto receptionist policy".

**Logs and recordings.** On the read side are "List call logs", "Get account's call logs", "Get call log details" and "Get call QoS". Recordings are reached through "Get call recordings", "Get user's recordings" and "Download a phone recording transcript". The group also contains "Sync user's call logs", "Delete a user's call log" and "Update Voicemail Read Status".

**SMS and fax.** An app can get a user's SMS sessions, get the details of a session and sync SMS by session ID. It can list and update the opt statuses of phone numbers assigned to an SMS campaign. Fax work is covered by "Upload fax file" and "Send fax". Two usage reports belong here as well, one for fax charges and one for SMS/MMS charges.